Third-party sellers on a plugin marketplace submit extensions, and an agent installs and runs each one on the marketplace's servers. A second agent handles internal release scripts. To save setup time, the developer wants both under one shared configuration.

For untrusted code in Claude Managed Agents self-hosted sandboxes, the rule is one workspace plus one environment per trust boundary, meaning per group of code and data that should stay apart from the others. Seller plugins get their own workspace and environment, and release scripts get another pair.

```python
environment = client.beta.environments.create(
    name="plugin-review", config={"type": "self_hosted"}
)
```

Each environment needs its own `ANTHROPIC_ENVIRONMENT_KEY`, which covers only that environment's work queue. Isolation inside the container is also the marketplace's job, because Anthropic cannot sandbox tool execution there.